**Planning stock with no connected tools**

A business that has linked no software can still get a full reorder plan. It needs a sales history in CSV form and a count of stock on hand, in one file or two, and a tally made on a clipboard qualifies as the count. The result matches what a connected setup produces. Where a connector does exist, Shopify is the preferred place to pull sales and inventory levels from, with Square and NetSuite handled identically. These input rules belong to the inventory-planner skill in Anthropic's Small Business plugin.